`archive` is the method on `client.beta().agents()`, in the Java SDK's beta namespace, that archives an agent in Claude Managed Agents. It is called with just the agent's ID, with no params builder. The object it returns has an `archivedAt()` value, which gives the time of archiving and is optional, so it is unwrapped before printing.

```java
var archived = client.beta().agents().archive(agent.id());
System.out.println("Archived at: " + archived.archivedAt().orElseThrow());
```